Nadia runs a small support team and keeps typing vague requests to Claude in Slack, such as asking it to think about the refund queue. A week later she has six conversations that she can't mark as finished, each holding a long write-up that she still has to make a decision about.

The cause lies in how Claude Tag works. Claude Tag is the way to use Claude by tagging it in from Slack, and it runs every task in its own thread. A thread closes when someone can confirm that the work is done. When a task has no verifiable end state, Claude produces an open-ended report, and the thread stays open while Nadia decides what to do with it. She should give each request an end that a person can check, such as a summary posted in the thread.